Context-as-leverage is the label that Claude Academy's AI Capabilities and Limitations course gives to strategies for working with an AI model's context window, the fixed-size workspace holding everything the model can attend to. There are three such strategies. Front-loading puts important material at the start. Chunking divides long work into smaller pieces. Re-supplying provides critical context to the model again.